**Q: A helper function of mine receives an Anthropic client that was built somewhere else. How can it change one tracing setting without knowing what the caller configured?**

Read the configuration from the client itself. An existing Anthropic Python client exposes its OpenTelemetry settings as `client.open_telemetry`. Unpack that value with `**` into a new dict, then write the one key you want to change after it:

```python
def for_conversation(client, conversation_id):
    return client.with_options(
        open_telemetry={**client.open_telemetry, "conversation_id": conversation_id}
    )
```

The helper keeps settings like `tracer_provider` and `traces` without naming them. Starting from `client.open_telemetry` matters here because `with_options()`, which returns a copy of the client, replaces the whole `open_telemetry` option and does not merge it.